Suppose a member of a Medicaid payer has the payer's `medicaid` coverage span and also a `medicare` span under the same `bene_id`, and their `[effective_from, effective_to]` ranges overlap. In the anthropics/healthcare fraud-detection skill, an overlapping span with a different `program` is the record of other coverage, and it is what detector D21 looks for. This is how the skill represents coordination of benefits and third-party liability (COB/TPL): as rows in `enrollment`, with no separate table.